**Finding out why a request was refused (Go SDK)**

*Right now I detect declined Claude API requests by scanning the reply text for apologetic phrases. It's brittle. Does the response carry anything structured?*

It does, and you can drop the text matching. In the Anthropic Go SDK, compare `resp.StopReason` with `anthropic.StopReasonRefusal`. When they match, the response includes `StopDetails`, a structured description of the refusal with a `Category` and an `Explanation`:

```go
if resp.StopReason == anthropic.StopReasonRefusal {
    fmt.Println("Category:", resp.StopDetails.Category)
    fmt.Println("Explanation:", resp.StopDetails.Explanation)
}
```

Test the stop reason first, as the snippet does, since a refusal is the condition under which these details are included.